**Q: QuickDesign skill: which model for what?**

The QuickDesign CLI skill, part of the `quickdesign` plugin in the claude-plugins-community repository, gives each model its own job. Seedance 2.0 R2V (reference-to-video) is the default for UGC, promo and talking-avatar video. Nano Banana 2 is the default for image edits and for product compositions built from several reference images. Kling 3 Pro serves as the budget alternative for loops and for b-roll without speech. Seedance 2.0 I2V (image-to-video) is treated as a niche option, and Claude uses it only when the user explicitly opts in. Each has a card in the skill's `models/` folder: `seedance-2.0-r2v.md`, `nano-banana-2.md`, `kling-3-pro.md` and `seedance-2.0-i2v.md`.